Streaming refusals differ from other Claude API refusals in timing as the user sees it: the safety classifier's decline can arrive once text is already on screen. An app that streams therefore has this case to handle in addition to ordinary refusal handling. As with any refusal, the partial output is discarded and the explanation or the app's own message is shown.